A technical lead at a property management firm sees that tool definitions fill much of the context window before a tenant's question is even read. He has to justify a redesign to his manager and wants to know how much room it could free.

The Claude Cookbook recipe "Tool search with embeddings" gives a figure. Replacing hundreds of upfront definitions with a single `tool_search` tool, which returns relevant capabilities on demand, cuts context usage by 90% or more. The same change enables applications that scale to thousands of tools, whereas sending every definition upfront becomes impractical beyond about 100 tools. To follow the pattern, his team would implement the search client-side in Python and use semantic embeddings to discover tools. The recipe does this with the `anthropic` SDK, the model `claude-sonnet-5-5` and the embedding model `all-MiniLM-L6-v2`.